**String-returning members and action members**

`read_page`, `get_page_text`, `find`, `read_console`, `read_network` and `javascript_exec` each return a string in a driver for the beta browser toolset in Anthropic's Python and TypeScript SDKs. Claude reads that string as returned, and an empty string appears as `(empty)`. Action members such as `left_click` work differently: they return either nothing or one line of text. Claude then gets a short confirmation like `Clicked.`, and any returned line follows in a separate text block.